A litigation support specialist has a new case to set up and a partner asking for every spreadsheet that mentions a certain supplier. He wants to know which of his review platforms an AI assistant can reach.

For e-discovery and review, Anthropic's article "Claude for the legal industry" names three MCP connectors, which let Claude interact with systems legal teams already rely on. Everlaw fits the partner's request: Claude can search, organize and retrieve documents from Everlaw projects using metadata, keywords and document types, with direct review links. Relativity fits the setup work: Claude can stand up matters, shape workspace schema, govern access and analyze usage in RelativityOne, Relativity's AI platform for legal data intelligence. Consilio gives Claude a client's own live matters and Consilio's Aurora Legal AI, with every response scoped to what the user is already entitled to see.